**Thousands of survey answers, sent as a group**

Every quarter, an HR analyst named Leila classifies several thousand free-text survey answers with Claude. Her Python script loops over them one request at a time, and she would like to submit them together and remove old jobs once she is done with them.

The Message Batches API, for handling messages in batches, is the feature to look at. The Anthropic Python SDK added it in version 0.36.0 (2024-10-08).

Cleanup came later. The message batch delete endpoint was added in version 0.43.0 (2025-01-14). An installation from 0.36.0 through 0.42.0 therefore has the Message Batches API without the delete endpoint. Since Leila wants both to submit batches and to delete them through the SDK, 0.43.0 is the lowest version that covers her workflow.